**Two services, two old thinking configs, both moving to Claude Opus 5.6**

*One of our Messages API services runs Claude Sonnet 5.5 with `between_tools`. The other runs Claude Opus 4.5 with a token budget. Will either config survive the move?*

Neither one will. `claude-opus-5-6` answers both of these settings with a 400 error:

- `thinking: {"type": "between_tools"}`, which turns off up-front thinking on Claude Sonnet 5.5
- `thinking: {"type": "enabled", "budget_tokens": N}`, the thinking budget found in Claude Opus 4.6, 4.5 and 4.1 code

Both services get the same replacement: adaptive thinking plus an effort level in `output_config.effort`, which controls how much the model thinks.

```json
{
  "model": "claude-opus-5-6",
  "max_tokens": 16000,
  "thinking": { "type": "adaptive" },
  "output_config": { "effort": "medium" },
  "messages": [{ "role": "user", "content": "..." }]
}
```

For the former `between_tools` service, pick a lower level such as `low` if you want less thinking.